While planning a shared-screen support feature, Kwame, an engineering lead, asks his team how they would keep certain parts of a page out of the support agent's view. The Zoom Cobrowse SDK handles this with privacy masking, which hides sensitive information from agents.

The features reference in the partner-built Zoom plugin for Claude, kept in Anthropic's knowledge-work-plugins repository, shows two ways to apply it. The first is in the markup, where a data attribute goes on an individual HTML element:

```html
<div data-cobrowse-mask="true">Sensitive content</div>
```

The second is in JavaScript, where a list of CSS selectors is passed in the constructor options:

```javascript
const cobrowse = new ZoomCobrowse({
  sdkKey: SDK_KEY,
  token: token,
  masking: {
    selectors: ['.sensitive-data']
  }
});
```

Kwame's team can therefore mark elements one at a time in the HTML or name them by selector when the instance is created.